Dmitri wrote one typed helper function to process every Claude organization report his retail employer pulls in Python. It passes type checks for activity data, yet it is rejected as soon as he hands it consumption or spending results.

The cause is that the beta analytics methods in the Anthropic Python SDK return two different page types. Under `client.beta.organization.analytics`, six resources return `SyncReportPageCursor`: `usage`, `cost`, `usage_report`, `user_usage_report`, `cost_report` and `user_cost_report`. The other eight return `SyncPageCursor`: `summaries`, `users`, `projects`, `apps.chat.projects`, `connectors`, `plugins`, `skills` and `artifacts`.

```python
analytics = client.beta.organization.analytics
analytics.users.list(**params)  # SyncPageCursor[BetaAnalyticsUserActivity]
analytics.usage.list(**params)  # SyncReportPageCursor[BetaAnalyticsUsageItem]
```

Here `client` is the SDK client and `params` holds the request parameters. Dmitri had annotated only `SyncPageCursor`, so his helper needs to accept `SyncReportPageCursor` for the usage and cost calls too.